# Worked example: limits that a long Claude Code job runs into

Priya coordinates a large refactoring with several Claude Code sessions on one laptop, plus a workflow in the Code tab of the desktop app. Her notes compare behavior before and after version 2.1.323, released on November 12, 2026.

| Limit | Before | From 2.1.323 |
|---|---|---|
| Messages each session on the same machine can send the others without a prompt from her | about 20 | 100,000 |
| Messages a Claude Desktop Code tab session can send to her other sessions before waiting for her to type | 20 | 100,000 |
| Maximum of `CLAUDE_CODE_OVERLOADED_RETRY_MAX_DELAY_MS` | 64000 | 300000 |

The first two rows explain what she noticed earliest. On the older version, a session that reported to the others needed a prompt from her after roughly 20 messages. After the update the allowance was large enough that she did not reach it.

For the third row, she wanted the highest value that the variable accepts, which the release had raised:

```bash
export CLAUDE_CODE_OVERLOADED_RETRY_MAX_DELAY_MS=300000
```

Under the earlier ceiling, 64000 was as far as she could go.

Later that day her account hit a usage limit while the workflow was running. Version 2.1.323 had changed workflows in the desktop app's Code tab to pause at a usage limit and continue once it resets, so she left the workflow paused and it carried on after the reset.